**Putting a finished deck into cloud storage**

A regional sales manager has just had Claude build a slide deck for a quarterly meeting. His team finds everything in shared cloud storage, so he wants the deck there.

Claude's connector file transfers cover this case. A user can ask Claude to send a file to a connected app, and Claude's changelog gives nearly this example: "putting a deck Claude made into your cloud storage." The transfer also runs in the other direction, since a user can ask Claude to save a file that the app offers.

The manager therefore asks Claude to send the deck to his connected storage app. If this is the first file going to that app, Claude asks him before sending it. The request works with a directory connector whose developer has added file support.